The authentication history page in the Claude Console, at `platform.claude.com/keys/workload-identity?tab=history`, shows the deny reason for a failed Workload Identity Federation (WIF) token exchange. The exchange is the `POST /v1/oauth/token` call in which a workload, such as one on Google Cloud, trades its identity token for a Claude API access token. The page is the place to look when that call returns the opaque `401` `authentication_error` response with the message `Authentication failed`.